Suppose a user never stated a cost limit per task, and the eval-based latency search on their Claude API workload skips a paid change because it exceeds the default limit. That lever's row in the options table shows the price and adds that no extra cost was agreed. Had the user named the limit themselves, the row would need the price without that added statement. In both cases the status is "not tried" and the reason is "above your cost limit".